# Decision guide: which hook event has the data you need?

Hooks in the Python Agent SDK (`claude-agent-sdk`) are callbacks tied to events, and each event delivers its own input type. Start from the piece of data that you want, then pick the event.

**You want the text that was submitted.** Choose `UserPromptSubmit`. Its input, `UserPromptSubmitHookInput`, adds only `prompt`, a string with the submitted prompt, to the base fields and the event name.

**You want to see a tool call before it runs.** Choose `PreToolUse`. In `PreToolUseHookInput`, the string `tool_name` says which tool is about to execute, `tool_input` is a `dict[str, Any]` of its parameters, and the string `tool_use_id` uniquely identifies this use. No response is included.

**You want what the tool returned.** Choose `PostToolUse`, which is called after a tool call succeeds. `PostToolUseHookInput` has `tool_response` (typed `Any`) next to `tool_name`, `tool_input` and `tool_use_id`, which now describe the call that was executed. For an execution that failed, use `PostToolUseFailure` instead.

**You want to act when execution stops.** Choose `Stop`. `StopHookInput` always includes the boolean `stop_hook_active`, which reads `True` if Claude is already carrying on as the result of a stop hook.

**You want one callback for several events.** Branch on `hook_event_name`. `PreToolUseHookInput`, `PostToolUseHookInput`, `PostToolUseFailureHookInput`, `UserPromptSubmitHookInput` and `StopHookInput` are all subclasses of `BaseHookInput`, and in each one that key is a `Literal` that never varies: `"PreToolUse"`, `"PostToolUse"`, `"PostToolUseFailure"`, `"UserPromptSubmit"` and `"Stop"` respectively.